An on-call engineer creates a public Slack channel for a new outage and names it the usual way, expecting Claude to appear by itself. It doesn't.

The automatic arrival in Claude Tag comes from an auto-join pattern, a channel name rule that makes Claude join matching public channels when they are created or renamed. The company recently confined Claude to a few chosen channels by turning off **Respond in all channels** on the **Slack** page. While a channel's workspace follows that off state, Claude doesn't join a new matching channel.

Adding the channel takes two actions. Someone invites Claude to it in Slack, and an Owner or a Claude Tag admin turns on **Enable Claude Tag in this channel** at the top of the **General** tab on the channel's page, under **Claude's access > Channels**.